A data analyst at a valve maker has built a tidy combined workbook and is puzzled that defect reports don't pull their dimensions from it.

That is by design in the `ncr-writeup` skill of Anthropic's Claude for Manufacturing plugin. The skill takes inspection measurements from the quality system export, a CSV or XLSX file in the Microsoft 365 folder, rather than from the consolidated workbook. A nonconformance report (NCR) quotes the condition as measured, such as "hole diameter 0.512 in," and that is the value the gage wrote, not the normalized one. The analyst's workbook still matters: everything about identity comes from the consolidated dataset, namely which work order, which lot and where the parts are. The skill refers to *What this dataset is authoritative for* in `../../shared/contracts/consolidated-dataset.md`.